Forking the client library is the plan on the whiteboard at a startup that writes captions for pottery-class videos. Their Java service must send Claude a request option that none of the builder's typed setters cover, and patching the library looks like the only way.

No fork is needed. The Anthropic Java SDK is typed around the documented Claude API, but it also supports undocumented or not yet supported parts of it. Three methods set undocumented request parameters, and the right one depends on where the value travels in the HTTP request:

- `putAdditionalHeader` adds a header.
- `putAdditionalQueryParam` adds a query parameter to the URL.
- `putAdditionalBodyProperty` adds a property to the request body.

An option that belongs in the body calls for `putAdditionalBodyProperty`. The team stays on the published `com.anthropic:anthropic-java` artifact and has no private copy to maintain.